**Which time units does the date-math tool in the Claude Vertex AI reminder example accept, and what comes back?**

The tool function is `add_duration_to_datetime`, part of the Python reminder example in the Claude Academy course on Claude with Google Cloud's Vertex AI. It handles six units: seconds, minutes, hours, days, weeks and months. What it returns is a formatted datetime string.

In the course's test, Claude is asked for a reminder 177 days after January 1st, 2050. Claude calls `add_duration_to_datetime`, and the tool result is this string:

```
Monday, June 27, 2050 12:00:00 AM
```

Claude then goes on to call `set_reminder`, the example's reminder tool, with that date.